Memory stores (beta) are scoped to a workspace in Claude Managed Agents, and each one holds text documents optimized for Claude. Once attached to a session, a store appears as a directory mounted in that session's sandbox. The agent handles it with its ordinary file tools, so the agent toolset has to be enabled when the agent is created. Two setups differ: self-hosted sandboxes receive a synced copy instead of a live mount, and on Amazon Bedrock the agent uses memory tools run by the service.